Parallel tool use is the part of Claude Platform's tool use that covers parallel tool calls, meaning multiple calls that Claude makes together. These calls are under the developer's control, since they can be enabled and they can be disabled. The topic also includes how to format parallel calls, guidance on the message history of a conversation that contains them, and troubleshooting.